**My post-run hook posts to our team chat. Can it include which Claude Code session triggered it, when I'm driving the session through Remote Control?**

Yes. Read `CLAUDE_CODE_BRIDGE_SESSION_ID`. Claude Code sets it automatically in hook command and Bash tool subprocesses while the session has an active Remote Control connection, and removes it when that connection ends, so your script should handle an empty value. It holds the session's ID in `session_` form, the same identifier that appears in the session's `claude.ai/code` URL, which lets a script link back to the session that ran it.

```bash
echo $CLAUDE_CODE_BRIDGE_SESSION_ID
```

You need Claude Code v2.1.199 or later. For cloud sessions, read `CLAUDE_CODE_REMOTE_SESSION_ID` instead.